A home-appraisal assistant asks a county records system for a property's sale history, and the lookup can take ten minutes. The conversation sits frozen the whole time, so the developer has added a spinner and an apology message.

Async tools on Claude Platform fit this case. The application answers the slow tool call right away and sends the actual result later, once the records arrive. To find models that allow it, query the Models API and read `async_tools.supported` inside each model's `capabilities` object.

A value of `true` means the model supports async tools, but the API can still turn down a particular request. Two examples are a call that can't be async and an organization that has HIPAA readiness enabled. The assistant therefore still needs error handling on these requests.